**Is `evaluated_permission: ask` proof that a call still needs approval after a reconnect?**

*I figured the value flips to `allow` once I confirm. This is Claude Managed Agents.*

It doesn't flip. After you reconnect to a paused session in Claude Managed Agents (beta), a tool call that you already approved still shows `ask`. Search the session's events for your earlier `user.tool_confirmation` before you send another one.

Some calls should be skipped entirely. Skip a call when its session thread has terminated. Skip it also when the thread already shows an `agent.tool_result` or a `user.custom_tool_result` for that call that you didn't send. Run these checks on each call that `stop_reason.event_ids` lists on the latest `session.status_idle` event.